**Is it OK to print `subagent_retry.error_category` straight to my users in a TypeScript Agent SDK app?**

Don't display it directly. `error_category` is a token for picking wording that you write yourself. It sits in the `subagent_retry` object of `tool_progress` messages (Agent SDK v0.3.214 or later) and takes six values: `rate_limit`, `overloaded`, `authentication_failed`, `server_error`, `cloud_credential_error` and `unknown`. Later releases can introduce more, so give any unrecognized value the same treatment as `unknown`.

```typescript
const labels: Record<string, string> = {
  rate_limit: "Rate limited, retrying",
  overloaded: "Service overloaded, retrying",
  authentication_failed: "Authentication failed, retrying",
  server_error: "Server error, retrying",
  cloud_credential_error: "Cloud credential problem, retrying",
  unknown: "Retrying",
};

const labelFor = (category: string) => labels[category] ?? labels.unknown;
```